WebSocket MCP servers connected to Claude Code have a per-message size limit of 16 MiB. If the server sends a single message larger than that, Claude Code closes the connection, and every call in progress on that server fails. Maintainers of WebSocket servers should keep each message under the limit by returning less data per message.